**Our prompt assembly is spread over a dozen helpers, and nobody knows which ones touch old turns. How would Claude Code track them down?**

It compares the requests that your app builds. In its Find step, `/claude-api preserved-thinking-migration` (from the `claude-api` skill in Claude Code) captures a few multi-turn sessions from your own integration. It then diffs each request against the one that follows it and lists every place where your code edits the prefix. The prefix is the `system` prompt, the `tools` and the messages before a `thinking` block, and preserved thinking keeps the block valid only while they stay unchanged. Run the subcommand in the repository that builds the requests. Its test requests and later replays are billed at the model's normal rates, after you approve the cost.